A warehouse dispatch assistant has a home-made countdown. After each reply from Claude it records a timestamp, and before the next call it guesses whether the server still remembers the conversation or needs the whole history again.

The countdown can go. The assistant uses message threads, a Messages API beta (header `message-threads-2026-08-12`) in which the server briefly keeps the conversation. A clock can't predict a thread's expiry reliably: 5 minutes after the last stored response is the planning figure, but a thread might end sooner or last up to 1 hour.

The simpler approach is to send the continue request, with the new messages and `previous_message_id`, and look at the outcome. If it succeeds, carry on. If it returns a 404 with the code `thread_not_found`, replay by sending the full conversation with `system` and `tools` in a new create request.